A failing check on Ruben's pull request could be fixed in two ways: loosen the input validation or correct the caller. He expected the automated helper to ask which he preferred. Instead he came back from lunch to a pushed commit that took the first route.

That is how PR Steward aims to behave with no instructions. PR Steward is the agent that works on GitHub pull requests you open in repositories where it's on, and by default it picks an approach itself and doesn't ask you which to take.

When Ruben has a preference, he can state it by starting a comment with `@claude` on a pull request that he opened, or enter instructions for all his pull requests in his claude.ai settings. To undo this push, he reverts the commits named in the progress comment that followed it.